# How to summarize GitHub allowlist changes and token imports with the Claude Compliance API

This procedure builds a short report, in Python, from two activity types in the feed at `GET /v1/compliance/activities`.

**1. Request both types.**

```http
GET /v1/compliance/activities?activity_types[]=github_app_link_allowlist_updated&activity_types[]=github_token_import
```

Keep paging until `has_more` is `false`, collecting the `data` items into one list.

**2. Handle allowlist updates.** `github_app_link_allowlist_updated` appears when the organization's allowlist of GitHub accounts for the Claude GitHub App is turned on, turned off or edited. `enabled` gives the state afterwards. `github_account_ids_added` and `github_account_ids_removed` list the affected organization or user accounts by numeric GitHub ID rather than by login. Each array is optional and is capped at 1,000 entries.

**3. Count import outcomes.** `github_token_import` records a user's attempt to import a personal GitHub access token for Claude Code, with a required `result` and a required `source` describing how the token was imported. `result` is one of `"imported"`, `"failed_internal"`, `"rejected_feature_disabled"`, `"rejected_invalid_credential"`, `"rejected_missing_repo_scope"`, `"rejected_tenant_not_ready"`, `"rejected_zdr_policy"` or `"unspecified"`.

```python
from collections import Counter

def summarize(activities):
    outcomes = Counter()
    for a in activities:
        if a.get("type") == "github_token_import":
            outcomes[a["result"]] += 1
        elif a.get("type") == "github_app_link_allowlist_updated":
            print("enabled:", a["enabled"],
                  "added:", a.get("github_account_ids_added", []),
                  "removed:", a.get("github_account_ids_removed", []))
    rejected = sum(n for r, n in outcomes.items() if r.startswith("rejected_"))
    return outcomes, rejected
```

**4. Read the totals.** Five of the eight values begin with `rejected_`, so the `rejected` sum covers them all. `"failed_internal"` and `"unspecified"` stay as separate counts in `outcomes`.